**Q: We run Infor M3. I've heard the Claude for Manufacturing quoting skill can't get a standard cost from it and falls back on purchase price. True?**

True. The `quote-build` skill in the Claude for Manufacturing plugin states that Infor M3 gives no standard cost, so for Infor M3 it uses last purchase price first, following the plugin's `shared/erp-connectors.md`.

The general rule for standard cost and item master data from the ERP, whether NetSuite or Infor M3, is that each cost is read from the field that the plant profile's cost map names. One safeguard applies to every such field: if it equals the sell price, it is never treated as a cost.